**Which thread errors does the Claude SDK helper leave to me, and can it fall back to ordinary requests when a thread isn't supported?**

Two errors from message threads (beta on the Claude API) surface in your code: `thread_fingerprint_mismatch` and `thread_unsupported_request`. For the second, the helper can proceed without the `thread` parameter if you set an option when creating it:

| SDK | Option | Value |
| --- | --- | --- |
| Python | `unsupported_request_behavior` | `continue_unthreaded` |
| Ruby | `unsupported_request_behavior` | `:continue_unthreaded` |
| TypeScript, PHP | `unsupportedRequestBehavior` | `continue_unthreaded` |
| Java | `unsupportedRequestBehavior` | `CONTINUE_UNTHREADED` |
| C# | `UnsupportedRequestBehavior` | `ContinueUnthreaded` |
| Go | `UnsupportedRequestBehavior` | `BetaMessageThreadUnsupportedRequestBehaviorContinueUnthreaded` |

A `thread_fingerprint_mismatch` error, returned for example when a continue request adds or drops `fallbacks`, is one you handle yourself.